# How to diagnose a brokered Entra sign-in for Claude Desktop on 3P on a Mac

Claude Desktop on 3P can sign a user in to Microsoft Entra ID through the OS identity broker, the operating system's native Microsoft sign-in component. On macOS, the broker comes from the Intune Company Portal app working with the Microsoft Enterprise SSO plug-in. Follow these steps when a Mac shows the error "The OS identity broker is unavailable".

**1. Look for Company Portal.** Confirm that the Intune Company Portal app is installed on the Mac, since it is one of the two parts that provide the broker.

**2. Look for the profile.** Confirm that the Enterprise SSO configuration profile has been deployed to the same Mac. Check this even when step 1 passes, because an installed app and a deployed profile are two separate conditions.

**3. Read the broker's diagnostics.** The broker keeps its own diagnostic log outside Claude Desktop, so you use an operating system tool to read it. On a Mac, Company Portal writes to the unified log. Open Terminal and run:

```
log show --predicate 'subsystem == "com.microsoft.CompanyPortalMac"' --last 1h
```

The predicate selects entries from the `com.microsoft.CompanyPortalMac` subsystem, and `--last 1h` covers the past hour. If the failed attempt is older than that, have the user try signing in again and then run the command.

These steps are specific to macOS. On Windows the broker also logs outside the app, but its events go to Event Viewer rather than to the unified log.